**The word `Enter`: typed out or pressed?**

The same string can lead to different actions in Claude's browser use tool. Sent as literal input, `"Enter"` puts five characters at the current focus; sent as a key name, it presses the Enter key. Literal entry is `type`, while key names belong to `key` and `hold_key`. A third reading exists, in which the string is JavaScript to run, and that applies to `javascript_exec`, a member that is off by default. In `browser_toolset_20260801` the input carrying the string is called `text` in every case.